To keep context small, a developer of a tabletop role-playing companion wrote a routine that starts a fresh session every few hours and pastes in a hand-made recap. The game-master agent runs on a self-hosted Claude Managed Agents server, which can handle this itself.

A turn compacts its history when the context reaches a trigger size. By default, that size is about 90% of each model's context window. The setting `compaction.triggers` changes it per model: each key is a model ID, and each value is a context size in tokens.

```yaml
compaction:
  triggers:
    <model-id>: 80000
```

Three conditions apply. The minimum value is `50000`. Every model listed must support compaction. The setting is file only, so it has no environment variable and belongs in the server's YAML settings file, followed by a restart of the servers.